A business analyst writes acceptance criteria for several products, each with its own project in Cucumber Studio. Ahead of a review, he wants an assistant to locate one project and gather the scenarios that carry a particular tag.

The Cucumber Studio MCP server, a Model Context Protocol (MCP) server listed in the Claude plugin marketplace, has tools for both halves of that request. Two of them deal with projects:

```
cucumberstudio_list_projects
cucumberstudio_get_project
```

Three deal with test scenarios:

```
cucumberstudio_list_scenarios
cucumberstudio_get_scenario
cucumberstudio_find_scenarios_by_tags
```

Going by the names, the project pair lists projects and fetches a single one. The scenario trio lists scenarios, fetches one scenario, and finds scenarios by their tags. The last of these, `cucumberstudio_find_scenarios_by_tags`, is the one that matches the analyst's tag search.